**Shortening history when thinking blocks are bound to it**

Claude models with preserved thinking, such as Sonnet 5.5 and later, validate replayed thinking against the earlier conversation as the client sent it. An app that summarizes history on the client while retaining turns has four routes if it lacks the `compact-2026-09-04` beta. Two routes change the scheme: move to the Claude API's server-side compaction or context editing where the product can use them, or send only a summary and the new turn (simple compaction). The other two preserve it: remove retained thinking with a deterministic, recorded strip, or send `drop_block` to drop failing blocks. These routes apply to both keep-tail compaction and background compaction.